A member who asks Claude for something in a Slack channel can let it use the connectors on their own claude.ai account. That use covers only the member's own requests, and it stands apart from the connector configuration that an Owner or Claude Tag admin maintains. Claude Tag, Anthropic's Slack product for Team and Enterprise plans, calls this capability personal connectors in channels.